MCP in Enterprise Architecture is an in-scope topic of the MCP Enterprise Interest Group, the community group that documents enterprise requirements gaps in the Model Context Protocol (MCP). Under this topic the group works on defining how MCP fits into broader enterprise architecture. That includes integration with existing middleware, data platforms and agent orchestration layers.